Twenty-two tools for marketing measurement and budget planning become available to Claude through a single connector in the Claude marketplace. New users who are unsure what to ask first can turn to the example questions in its setup guide, which are there to help them get started. Both the 22 tools and the guide belong to the Lifesight connector, from the marketing measurement platform Lifesight.